**Annotated exchange: `resources/templates/list` on the wire in MCP 2026-07-28**

Three schema types take part when a Model Context Protocol (MCP) client asks a server which resource templates it has.

*Client to server: `ListResourceTemplatesRequest`.* The message consists of `jsonrpc: "2.0"`, an `id`, the method `resources/templates/list`, and a required `params` object typed as `PaginatedRequestParams`. Here `params` holds only `_meta`, which names the protocol version, the client and its capabilities.

```json
{
  "jsonrpc": "2.0",
  "id": "list-resource-templates-example",
  "method": "resources/templates/list",
  "params": {
    "_meta": {
      "io.modelcontextprotocol/protocolVersion": "2026-07-28",
      "io.modelcontextprotocol/clientInfo": {
        "name": "ExampleClient",
        "version": "1.0.0"
      },
      "io.modelcontextprotocol/clientCapabilities": {}
    }
  }
}
```

*Server to client: `ListResourceTemplatesResultResponse`.* This is the envelope for a successful answer. It carries `jsonrpc: "2.0"`, an `id`, and a `result`.

*Inside `result`: `ListResourceTemplatesResult`.* The object below is one possible value of that field.

```json
{
  "resultType": "complete",
  "resourceTemplates": [
    {
      "uriTemplate": "file:///{path}",
      "name": "Project Files",
      "title": "📁 Project Files",
      "description": "Access files in the project directory",
      "mimeType": "application/octet-stream",
      "icons": [
        {
          "src": "https://example.com/folder-icon.png",
          "mimeType": "image/png",
          "sizes": ["48x48"]
        }
      ]
    }
  ],
  "nextCursor": "next-page-cursor",
  "ttlMs": 3600000,
  "cacheScope": "public"
}
```

It lists a single template, `file:///{path}`, for accessing files in the project directory, with a 48x48 PNG icon. The template's `name` is "Project Files," and its `title` adds a folder emoji for display. The remaining keys describe the response as a whole: `resultType` is `"complete"`, `nextCursor` signals that more templates may exist, `ttlMs` is 3600000 milliseconds, and `cacheScope` is `"public"`.